A ticket lands for the Go developer of a garden-center advice line: "set the Claude traces to the content setting." The developer finds a long `option` name ending in `Content`, drops it straight into the client constructor's argument list, and isn't sure it belongs there.

In the Anthropic Go SDK, `option.OpenTelemetryContentModeContent` is a content mode value for OpenTelemetry tracing. It is passed as the argument to the client option `option.WithOpenTelemetryTracesContentMode`, and that option is what goes to `anthropic.NewClient`:

```go
client := anthropic.NewClient(
    option.WithTracerProvider(provider),
    option.WithOpenTelemetryTracesContentMode(option.OpenTelemetryContentModeContent),
)
```

The two names are easy to confuse because both mention OpenTelemetry and content mode. The one starting with `With` and containing `Traces` is the option, and the one ending in `ContentModeContent` is the value it receives. The `provider` in the first option is the tracer provider that creates the client's spans.